To read a list of Anthropic telemetry destinations from a Terraform configuration, use the Anthropic Terraform provider, which `terraform init` installs from the Terraform Registry when the configuration contains this line:

```hcl
source = "anthropics/anthropic"
```

The destinations come back in `items`, an attribute list that is read-only. The data source that supplies this list is named `anthropic_telemetry_destinations`, and like the rest of the provider it is public beta, pre-release software.